**New instructions from the user while tests keep running**

The user writes in while your application is leaving Claude's `wait` call unanswered and an async tool call on the Claude Messages API (one marked `status: "running"`) is unfinished. Stop holding, answer the `wait` call, and place the user's text last in that message. Since a call stays running, Anthropic recommends adding a space and these sentences at the end:

```text
If a message from the user follows that you have not answered and it needs a tool call, make that call now. Otherwise write your reply in a response with no call, even if you can only say that the work is still running. Do not call wait in that response.
```

They go in the `content` of the wait answer.